**Base URL and headers for Claude Tag bundle requests?**

Bundle requests in the Claude Tag API (beta, Claude Enterprise plan) go to `https://api.anthropic.com/v1/organizations/claude_tag/bundles`. They carry four headers: the API key in `x-api-key`, the version `2026-10-21` in `anthropic-version`, the beta name `experimental-claude-tag-2026-10-21` in `anthropic-beta`, and `content-type: application/json` for the body. Requests about one bundle add its `id` to the end of that URL. This curl request, which creates a bundle, shows all four headers and reads the key from the `ANTHROPIC_API_KEY` environment variable:

```bash
curl -X POST \
  "https://api.anthropic.com/v1/organizations/claude_tag/bundles" \
  -H "content-type: application/json" \
  -H "x-api-key: $ANTHROPIC_API_KEY" \
  -H "anthropic-version: 2026-10-21" \
  -H "anthropic-beta: experimental-claude-tag-2026-10-21" \
  -d '{"display_name": "Support tools"}'
```